`claude agents --effort` passes an effort value to the `claude agents` command, which opens agent view, Claude Code's research-preview screen for dispatching and managing background sessions. In Claude Code v2.1.210 the flag began accepting the value `ultracode`. Earlier versions dropped that value silently, so the command gave no sign that it had been ignored.

```bash
claude agents --effort ultracode
```